**Why `beta` appears in Claude memory code**

Names like `client.beta.messages.tool_runner` in the Python SDK, `betaMemoryTool` in TypeScript or `BetaMemoryToolHandler` in Java can suggest that persistent memory for Claude needs a beta header. The prefix reflects where the SDKs place their helper and tool-runner surfaces, namely the beta namespace. The underlying feature works without any beta header: it is the Claude API memory tool, declared as `{"type": "memory_20250818", "name": "memory"}` and available on all Claude 4 and later models.